**Can Claude check whether a patient's prescription is on their Medicare drug plan using the CMS Coverage connector?**

No, that falls outside what it covers. The CMS Coverage connector links Claude to the CMS Medicare Coverage Database, and its scope is Medicare Part B only. Part D prescription drug formularies are not included, and neither is Part A inpatient hospital coverage.

For Part B services, Claude can search and pull up National Coverage Determinations (NCDs, which are nationwide policies), Local Coverage Determinations (LCDs, which are regional policies), billing articles, and updates to coverage policy. A question about whether Medicare covers continuous glucose monitoring for type 2 diabetes suits the connector. A formulary lookup or an inpatient stay question does not.